"AI Fluency for educators", a Claude Academy course, answers one question: how can I apply the AI Fluency Framework to my personal teaching practice? It treats AI as a thinking partner for enhancing course design, creating coherent learning materials, and developing authentic assessments. Participants do this while modeling responsible AI collaboration for their students.